**Q: The Marketplace says "This application is not allowed by your administrator" when I try to add Claude. Is something wrong with my Claude account?**

No. That message comes from Google, not from Claude, and only a Google Workspace admin can clear it. It appears when you try to install a Marketplace app that your organization blocks, and many organizations block Marketplace installs by default. A greyed-out install button on the listing for Claude for Google Workspace, the beta sidebar extension for Google Docs, Sheets, and Slides, points to the same fix: your Workspace admin needs to allow or install Claude first. Ask the admin either to add Claude to the Marketplace allowlist or to install it for you through admin install.